The beta header `interleaved-thinking-2025-05-14` is required for interleaved thinking on Claude Opus 4.5 and Claude Haiku 4.5 in the Messages API. Interleaved thinking is reasoning between tool calls. These two models interleave only with extended thinking together with the beta. Extended thinking is deprecated, and combining it with interleaved thinking needs the beta, so the feature's status on both models is Beta rather than Available.